**Q: Product wants our Claude chat assistant to give customers real premium numbers. Is there a setting that makes the model calculate them?**

A: No setting does that. The feature you want on the Claude API is client-side tool use, which lets Claude take actions and retrieve information dynamically instead of reciting static prompt content. You describe a tool, such as `get_quote` in Anthropic's customer support agent guide (Python SDK, `claude-opus-5-6`), and Claude's part is to select that tool and specify its arguments.

The definition contains no pricing logic. It only signals to your application that a tool should be used with whatever arguments Claude supplied. Your own code runs the calculation and sends the result back, and Claude can then answer the customer with that figure.